Six features mark the enterprise-grade Claude Code plugin that the plugin-structure skill uses as an example: multi-level organization, MCP (Model Context Protocol) server integration, shared libraries, configuration management, security automation and monitoring integration. Developers working with the plugin-dev toolkit in the anthropics/claude-plugins-official repository will find this example in the file advanced-plugin.md.